The formats guide of the compose-outreach skill, in the partner-built Common Room plugin from Anthropic's knowledge-work-plugins repository, sets a ceiling on the length of an outreach email. Its wording is "3-5 sentences max. No paragraphs." Within that total the email has to acknowledge the prospect's signal, give a Value Bridge of 1-2 sentences tying the signal to something the sender can help with, and make a single ask.